After a three-month trial, Lucía, who manages engineering operations at a publishing house, wants to remove the default Claude Code configuration her team set up and start again from nothing. She has been searching for a way to wipe it.

The same Claude API endpoint that writes the defaults also clears them. Sending `null` as the value of `settings` to `POST /v1/organizations/claude_code/managed_settings/rbac_group_default` clears the RBAC group default Claude Code managed settings:

```bash
curl https://api.anthropic.com/v1/organizations/claude_code/managed_settings/rbac_group_default \
    -H 'Content-Type: application/json' \
    -H 'anthropic-beta: ce-claude-code-managed-settings-2026-10-06' \
    -H "Authorization: Bearer $ANTHROPIC_API_KEY" \
    -d '{"settings": null}'
```

The key in `$ANTHROPIC_API_KEY` must be an organization-level Admin API key with the `write:claude_code_managed_settings` scope. The beta header is mandatory, and leaving it out returns `404`. Lucía's company has to be a Claude Enterprise organization, since the Claude Code Managed Settings API is in beta and available to those organizations only.